**Role grant (Claude Enterprise)**

A role grant is how a group gains a surface in Claude Enterprise once that surface is on organization-wide. Surfaces are the places where members use Claude, such as Claude chat or Claude Code. The grant is made by attaching the surface to the role applied to the group, and every Custom-role member of that group then gets it. A surface that is left off the role stays out of that group's reach, even though it is switched on for the organization.